**Q: Where's the `access_type` field in the Claude Console's user profile form? I can't find it anywhere.**

You won't find it, because the Claude Console can't set `access_type`. This matters when you onboard a customer to Enterprise Frontier Safeguards (EFS) and that customer buys API access from your platform. For such a customer, create the user profile with the API.

The field's spelling depends on the SDK language you use:

| Language | Field name |
| --- | --- |
| Java, PHP | `accessType` |
| C#, Go | `AccessType` |
| Otherwise | `access_type` |

After creating the profile, mark it as eligible for EFS and store the user profile ID with your customer record.